**I subscribed to video in my Zoom RTMS app, so I assumed the presenter's shared screen would come through as part of it. Doesn't video include screen share?**

No. The Zoom Plugin's zoom-rtms skill says screen share is separate from video in Zoom Realtime Media Streams (RTMS), and you must subscribe to it on its own. The two differ in a pair of identifiers. Screen share messages use msg_type 16, whereas video messages use msg_type 15. The media flag, which is the bitmask value that identifies a media type, is 4 for screen share and 2 for video. A subscription covering only flag 2 leaves screen share out. The skill points to the screen share part of `references/media-types.md` for details.